**Q: The email on every `anthropic_access` event is null. Is that a bug? I expected the name of the Anthropic employee.**

It's intended. Access Transparency, which records views of your covered content by Anthropic personnel on the Compliance API Activity Feed, doesn't disclose individual employees. The `actor` object has the same value on every event. Two other fields describe the access:

```json
{
  "actor": { "type": "anthropic_actor", "email_address": null },
  "accessor_department": "Safeguards",
  "reason_code": "safety_review"
}
```

`accessor_department` is a string naming the Anthropic team that performed the access, here `Safeguards`. `reason_code` is an enum that says why, here `safety_review`. You can group events by team or by reason, but `actor` won't distinguish one person from another.